**Looking up an RBAC Group in Terraform**

To read an RBAC (role-based access control) Group with Anthropic's Terraform provider, a configuration needs the group's ID. That ID is passed as a string in `rbac_group_id`, the only required argument of the data source named `anthropic_rbac_group`. The provider that supplies this data source is public beta, pre-release software, and `terraform init` installs it for any configuration that uses this address:

```
source = "anthropics/anthropic"
```